**What a latency result entry contains**

A result entry in Claude API latency work lists seconds, quality, cost per task and the number of runs behind it. Beneath those comes each kept change's contribution. Where changes were measured alone, the contribution is that change's own measured ratio, labeled as such. After a search over configurations, it is how the result moves when that one change is removed. No billed run is made merely to complete the report.